An onboarding wiki for a restaurant menu-translation service has one link labeled "version stuff." New hires click it for two unrelated questions about Claude Opus 5.5: what the model name in the code refers to, and how long the model will stay around. Half of them leave without an answer.

The wiki needs two links, because Claude Platform keeps these topics on two pages.

For naming questions, "Model IDs and versioning" explains model IDs, aliases and pinned snapshots: https://platform.claude.com/docs/en/about-claude/models/model-ids-and-versions. Someone puzzling over the string `claude-opus-5-5` starts there.

For longevity questions, "Model deprecations" gives lifecycle status and retirement commitments for every Claude model: https://platform.claude.com/docs/en/about-claude/model-deprecations. Someone who has noticed that Claude Opus 5.5 is marked Active (legacy), with retirement not sooner than September 22, 2027, belongs on this second page.